Consider a client that passes an agent's summary to the next step of a pipeline. If it forwards the text assembled from live fragments, it may send only the beginning of the summary, because a loaded Claude Managed Agents (beta) server might stop sending `event_delta` events partway through an event. What was received is an unbroken prefix, with the remainder absent. The text to forward is the content of the buffered `agent.message` event, which is delivered in full even when deltas were shed.